Department-level enablement is a form of Claude Cowork training made up of customized sessions with executive sponsors, focused on the workflows relevant to each team. Each session should center on a real task from the team's actual work, not a demo walkthrough. Teams are equipped with ready-to-customize workflow templates and with the skills and plugins suited to their function. Skills are instruction sets Claude loads dynamically for specialized tasks, and plugins bundle skills, connectors and subagents together.